An organization rolling out Salesforce in Claude, the beta plugin that brings Salesforce data into Claude, can make it required for a group, have it installed by default, or leave it available for install. A Claude Primary Owner or Owner makes that choice for the groups meant to use the plugin, after the Salesforce admin's access step is finished. The choice is called the installation preference, and setting it begins with finding Salesforce Marketplace.